**I'm new to support work and just installed the customer-support plugin from anthropics/knowledge-work-plugins. How does /draft-response decide what tone to write in?**

It uses a "tone spectrum," a table that pairs eight kinds of situation with a named tone. Good news or wins call for a Celebratory tone, and a routine update is Professional. A technical response is Precise. Delayed delivery gets an Accountable tone, and bad news gets a Candid one. An issue or outage is handled as Urgent, while an escalation takes the tone labelled Executive. Billing and account matters are Precise, the same label used for technical responses, so the eight situations share seven distinct tone names.